**Claude Sonnet 5.5: 5-minute cache duration on fast sessions**

On the Claude API, the 5-minute duration is the shorter prompt cache lifetime and the one with the lower write price: $2.50 USD per million tokens on Claude Sonnet 5.5, against $4 USD for the 1-hour duration. Anthropic's 20-issue triage benchmark on that model found it 19% cheaper than the 1-hour duration on average when turns were not paused, with the three runs spanning 3% to 32%. The write prices alone predict about 20%. With 2-minute pauses, short enough for entries to survive, every run came in 21% to 24% cheaper.